# From Compile to Exit: A Timeline of a Zoom Video SDK Windows App

The Zoom plugin in the `anthropics/knowledge-work-plugins` repository, a partner-built Claude plugin for Zoom integrations, has a troubleshooting guide for Zoom Video SDK on Windows. Four of its points line up with stages in an application's life.

**Compile.** The class derived from `IZoomVideoSDKDelegate`, which receives SDK callbacks, has to implement all 80+ methods, among them `onSessionJoin()`, `onSessionLeave()` and `onError(ZoomVideoSDKErrors, int)`. The guide's sample leaves the override bodies empty. Omitting methods produces "Cannot instantiate abstract class".

**After the build.** All DLLs in `SDK\bin\` belong in the output directory; without them in the executable's directory, the program reports "DLL not found" at runtime. The post-build event `xcopy /Y /D "$(SolutionDir)SDK\bin\*.*" "$(OutDir)"` performs the copy.

**Setup.** For debugging, logging is enabled on a `ZoomVideoSDKInitParams` object with `params.enableLog = true` and a prefix such as `params.logFilePrefix = L"zoom_video_sdk"`. The log files appear in `%APPDATA%\ZoomVideoSDK\logs\`.

**Exit.** According to the guide, a crash on exit comes from cleaning up in the wrong order. Its correct sequence has four steps:

```cpp
void Cleanup() {
    // 1. Leave session first
    if (sdk->isInSession()) {
        sdk->leaveSession(false);
    }
    
    // 2. Wait for onSessionLeave callback
    // (process messages while waiting)
    
    // 3. Cleanup SDK
    sdk->cleanup();
    
    // 4. Destroy SDK object
    DestroyZoomVideoSDKObj();
}
```

Step 2 appears only as comments in this code. The wait for `onSessionLeave`, with messages processed throughout, falls between leaving the session and calling `sdk->cleanup()`.